"Should I update the customer with an interim response?" is one of four offers that Claude is told to make after writing an escalation brief. The others are to post the brief in a chat channel for the target team, to set a follow-up reminder, and to draft a customer-facing status update. These offers form step seven, "Offer Next Steps", of the customer-escalation skill in Anthropic's customer-support plugin.